**Q: To stop users' hooks in Claude Desktop on 3P, I was going to set `disableAllHooks` in our managed settings. Our own managed hooks are exempt from that, aren't they?**

They aren't. Setting `disableAllHooks` in a device's Claude Code managed settings turns off plugin hooks and your managed hooks alike. The exemption you're thinking of applies to a user's `disableAllHooks` setting, which doesn't stop managed hooks.

To keep your own hooks, turn off only user hooks by setting `allowManagedHooksOnly` to `true` in the managed settings. Hooks under the managed settings' `hooks` key keep running, as do those of a plugin that the same settings install and turn on. It does stop the hooks of plugins that Claude Desktop delivers, including ones from a `"required"` marketplace.